**Q: Building a restaurant-finder agent with Claude Managed Agents, and all I know is the user's city. Is that enough to give the web tools a location, and where do I enter it in the Console?**

A city is enough. `user_location` is an object with `"type": "approximate"` plus at least one of `city`, `region`, `country` (2-letter uppercase ISO 3166-1) or `timezone` (IANA). It applies to `web_search` only, so it belongs on that tool's `configs` entry and not on `web_fetch`:

```json
{
  "type": "web_search",
  "name": "web_search",
  "enabled": true,
  "user_location": { "type": "approximate", "city": "Chicago" }
}
```

In the Console, open the agent's **Raw** view to set it. The agent form provides the allow-list and block-list controls for the web tools, while `user_location` is set in Raw.